Two tools sit side by side in a hospital scheduling vendor's internal coding agent. One runs a package's test suite, which takes minutes, and the other lists the packages in the repository. The team wonders whether both need background handling once it adopts async tools on the Claude Messages API. They don't. In an async tool loop, the treatment follows the speed of the tool. A call to the slow `run_tests` tool starts the work in the background, and the loop replies with a running result, a `tool_result` block with `"status": "running"`. A call to the quick `list_packages` tool gets its final result right away, even while tests are running. The team writes this loop against the Messages API directly, on a model that supports async tools.